Workspace-only filesystem access is an Anthropic Sandbox Runtime (srt) recipe that denies reads outside the workspace. It blocks reading anything under `/Users` (use `/home` on Linux) with `denyRead`, then re-allows the current working directory with `"allowRead": ["."]` and makes it writable with `"allowWrite": ["."]`. System paths like `/usr` and `/lib` remain readable.

```json
{
  "network": {
    "allowedDomains": [],
    "deniedDomains": []
  },
  "filesystem": {
    "denyRead": ["/Users"],
    "allowRead": ["."],
    "allowWrite": ["."],
    "denyWrite": []
  }
}
```